A Rust developer who wants Claude to think adaptively before answering, and to get that thinking back as a summary, sets it on the request parameters. With the beta Rust SDK for the Claude API, the summary comes from `ThinkingDisplayMode::Summarized`, the adaptive mode comes from `ThinkingConfigAdaptive`, and the combined value goes into the `thinking` setter. The module `anthropic::types::messages` holds these types.

```rust
use anthropic::types::messages::{
    MessageCreateParams, MessageParam, ThinkingConfigAdaptive, ThinkingDisplayMode,
};

let params = MessageCreateParams::new(
    "claude-opus-5-6",
    [MessageParam::user("What is the capital of France?")],
    16000,
)
.thinking(ThinkingConfigAdaptive::new().display(ThinkingDisplayMode::Summarized));
```